A school office uses the Claude desktop app to email report cards through a remote MCP server. The developer knew that the Claude app gives such a tool call four minutes in total on the web and desktop, so he made the tool stop early and ask Claude to call it again. On the second call, it began at the top of the class list, and the same families got a second email.

A tool that spreads long work over several calls should skip finished work. When Claude calls it again, it picks up where it stopped. For the report cards, that means the tool checks which families were already emailed and starts with the first one that wasn't. Each call still returns before four minutes are up and tells Claude how many emails remain.